**Adding web search when the inference provider has none**

Some inference providers used with Claude Desktop on 3P offer no built-in web search. For those, the app bundles a connector that performs searches from the user's own device. An administrator enables it by adding an entry to the `managedMcpServers` configuration key and giving it `"server": "websearch"` in place of a transport. In the in-app configuration window, the same option appears under the name **Web search**. On Vertex and on the Anthropic API the model already has web search built in, so this entry is unnecessary for those two providers.